After tidying his Claude Code setup, Owen types `/radio` and gets a message about a plugin being off. The stock spinner tips have vanished too, although the custom tips his team wrote still appear.

Claude Code 2.1.333 (November 30, 2026) explains both observations. It changed `/stickers`, `/radio`, the shipped spinner tips and words, example prompts and the tab title's mark to need their built-in plugins running. Tips from `spinnerTipsOverride` and words from `spinnerVerbs` still show, which is why the team's tips survived. The release also changed the message for a command whose built-in plugin is off or not running: it names the plugin as `/plugin` lists it. Owen reads the name from the message, finds the matching entry in `/plugin`, and turns it back on.